**Verifying the ID token's signature**

The ID token in Sign in with Claude (beta) is a JSON Web Token: a set of claims about the user, signed by Anthropic. Verify that signature with a JWT library, and supply two inputs. The first is the keys, which are Anthropic's public keys, found at the `jwks_uri` listed in the discovery document. The second is the signing algorithm. Permit just the one your app uses, which is ES256 unless you switched the app to RS256, and don't accept everything the discovery document lists.